**Agent Proxy and the HubSpot credential**

The Agent Proxy is the component that injects the credential for the Claude Tag HubSpot connector. It does this at the network boundary, which lies outside the sandbox. The credential in question is the private app token from HubSpot that an admin enters in the connect form, the one Claude uses as its own when calling HubSpot's HTTP API.